**We call Claude through the OpenAI-compatible endpoint. I assumed those requests never appear in Claude API tracing. True?**

That assumption is out of date. Since December 15, 2026, API tracing, which exports OpenTelemetry spans to a destination you set up, covers requests to the OpenAI-compatible endpoint, `POST /v1/chat/completions`. These requests show up with an `anthropic.chat.completions.create` span, so filter on that name to find them. Review your destination's content setting as well. A telemetry destination set to Full content also receives the prompts and responses of these requests, which means chat completion text arrives there along with the spans.